**Migration notes: moving an offboarding check from Java to Go**

An internal service compares the members of a Claude organization against a staff roster. It calls the Claude Admin API, which SDK releases from August 26, 2026 on provide under the beta organization accessor. The service is being rewritten from Java to Go.

The Java version builds its parameters with a builder from `com.anthropic.models.beta.organization.*` and lets `.autoPager()` fetch page after page inside an ordinary loop:

```java
var params = UserListParams.builder().limit(10).build();
for (var user : client.beta().organization().users().list(params).autoPager()) {
    // compare with the roster
}
```

The Go version reads:

```go
users := client.Beta.Organization.Users.ListAutoPaging(ctx, anthropic.BetaOrganizationUserListParams{Limit: anthropic.Int(10)})
for users.Next() {
	user := users.Current() // compare with the roster
}
if err := users.Err(); err != nil { /* handle */ }
```

Four things change in the move.

1. **Where auto-paging is requested.** Java calls `list(params)` and appends `.autoPager()`. Go selects the behavior through the method name, `ListAutoPaging`.
2. **How parameters are built.** The builder chain becomes a struct literal. Go's types follow the pattern `anthropic.BetaOrganizationUserListParams`, and `Limit` is set with `anthropic.Int(10)`.
3. **How the loop advances.** `users.Next()` controls the loop, and `users.Current()` returns the member at the present position.
4. **Where errors are checked.** The Go code calls `users.Err()` once the loop has ended. The roster comparison should act on its results only after that check passes.

The service also logs which organization it inspected. In Go that lookup is `client.Beta.Organization.Get(ctx)`. A developer translating from a Python example will see `.retrieve()` there and needs to switch to `Get`.